Omar, a junior backend developer, used to choose a model from the list in Claude Desktop, sometimes hit a failure because it was unavailable, and try another. He also couldn't tell the options apart.

Two June 2026 releases reworked the model picker in Code. Claude Desktop v1.13576.0 (2026-06-16) placed the three headline models at the top level and moved older models and context-size variants under "More models". It gave each model a capability description and showed currently-unavailable models as disabled instead of letting them fail when selected.

Claude Desktop v1.14271.0 (2026-06-18) then showed restricted models as non-selectable with an explanatory badge, and made the picker reflect the organization's allowed default model. If Omar wants an older model, he opens "More models". If a restricted model can't be selected, its badge carries the explanation.